**We're preparing machines for the HIPAA configuration, and Claude Code's browser login gets stuck behind our firewall. We use SSO. What might we have missed?**

Check the browser sign-in hosts first: `assets-proxy.anthropic.com`, `hcaptcha.com`, `*.hcaptcha.com`, `captcha.claudeusercontent.com`, and `challenges.cloudflare.com`.

Because your organization uses single sign-on, Claude Code's browser sign-in also needs `sso.claude.com` and `api.workos.com`. Add `auth.workos.com` when your identity provider's single sign-on settings use that host.

These come in addition to `claude.ai`, `claude.com`, and `platform.claude.com`, which cover sign-in and token refresh. Allow each whole host through the proxy and firewall over HTTPS on port 443. Browser sign-in can still need hosts beyond these.